A QA engineer at a travel booking company keeps finding tickets marked finished whose code was never reviewed or whose tests still fail. She wants the team to agree, before the cycle begins, on what finished means.

The plan template of the `/sprint-planning` skill, in Anthropic's product-management plugin (repository anthropics/knowledge-work-plugins), includes a Definition of Done, a checklist of conditions that work meets to count as complete. It has four items:

```markdown
### Definition of Done
- [ ] Code reviewed and merged
- [ ] Tests passing
- [ ] Documentation updated (if applicable)
- [ ] Product sign-off
```

Only the documentation item carries a condition, "if applicable". Because the checklist is part of the sprint plan itself, she can point to it when a ticket lacks a review, passing tests or product sign-off.